`x-amz-security-token` is a conditional header for cURL calls to Claude Platform on AWS. Include it when signing with temporary AWS credentials, such as those from an IAM role, SSO or STS. Leave it out when the credentials are a long-term IAM user's. The Claude Platform on AWS SDK clients, which are in beta, decide this automatically from the source of the credentials.